**Q: I opened a background session while another Claude Code window was downloading an npm update, and after about ten seconds I got `Couldn't start the background service`. How long is it supposed to wait?**

Ten seconds was the limit before v2.1.257, so the open could fail with that message while the download was still running.

Claude Code v2.1.257 extended the wait. When you opened or dispatched a background session while another Claude Code process was downloading an npm update, it kept waiting up to two minutes while the install ran. The wait still has an end: past that limit, the attempt fails with `Claude Code is being updated by npm on this machine`. Background sessions are the ones listed in agent view (`claude agents`), a research-preview feature.